When a tutoring app has streamed Claude's thinking summary and answer and the student sends a second question, the app needs Claude's first message for the next Claude API request. Anthropic's guidance is to have the SDK's helper assemble that final message. The reason is a part of the thinking block that trails everything else in the block during streaming and that needs to be kept: the signature.